Default models in a Claude Enterprise organization exist at two levels. The organization default applies to every member. A custom role default applies to the members assigned to that role, and for them it takes precedence over the organization default. Role-level defaults are how an admin gives different teams different starting models, for instance leaving most people on Anthropic's recommended default while one group begins on another model.